Two email campaigns can differ in opens, clicks, unsubscribes and bounces without it being clear whether the gap matters. The Email Marketing for GoHighLevel plugin, a MakeBox plugin in the Claude marketplace, has a skill that compares two or more campaigns on those four measures and is described as saying honestly whether the difference means something. Its name is `compare-email-campaigns`.